Halfway through assembling a plugin for her support team, a customer service manager needs to record what it is called, which release it is and who made it. That information goes in the manifest, `.claude-plugin/plugin.json`. The example templates of the create-cowork-plugin skill (in the cowork-plugin-management plugin of Anthropic's knowledge-work-plugins repository) show its fields: `name`, `version` set to `"0.1.0"`, `description`, and an `author` object with a `name` field. All three examples have these four.

The full-featured example, `engineering-workflow`, also adds a `keywords` array:

```json
{
  "name": "engineering-workflow",
  "version": "0.1.0",
  "description": "Streamline engineering workflows: standup prep, ticket management, and code quality",
  "author": {
    "name": "User"
  },
  "keywords": ["engineering", "workflow", "tickets", "standup"]
}
```

The minimal `meeting-notes` and standard `code-quality` examples leave `keywords` out. She can copy either shape and replace the values with her own.